At an insurance company, the head of engineering notices that AI-written changes pile up waiting for two senior reviewers. He wonders whether this queue matters and whether waiting another year to fix it would cost anything.

Anthropic's 2026 Agentic Coding Trends Report speaks to both questions. It says the gap between early adopters and late movers in agentic coding, where AI agents carry out programming work, is widening. It also says that organizations that figure out how to scale human oversight without creating bottlenecks are better positioned to maintain quality while moving faster.

The claim has two conditions that belong together: oversight must grow with the work, and it must not become a choke point. By the report's reasoning, his aim is to keep people reviewing while clearing the queue, since effective AI use still requires supervision and validation.